**Q: Opus 4.7 isn't searching or opening files as much as I'd like during agentic work. What's going on?**

Tool use is one of the default behaviors that Anthropic says changed between Opus 4.6 and Opus 4.7. Claude Opus 4.7 calls tools less often and reasons more, and Anthropic's April 16, 2026 article says this produces better results in many cases. If you want more tool use, such as more aggressive search or file reading during agentic work, Anthropic's advice is to provide guidance that explicitly describes when and why the tool should be used. The change is worth knowing about if you carefully tuned your prompts or harnesses for Opus 4.6.